Connectors from claude.ai that a user has never signed in to were tucked behind a "Show unused connectors" row in Claude Code 2.1.161, a change to the `/mcp` command. Linux users also gained middle-click paste support in that release, because copied text now goes to the PRIMARY selection as well as the clipboard. The copying is done through `wl-copy`, `xclip` or `xsel` when available, and it applies to the clipboard in fullscreen mode.